**How output from the developer's own code reaches the agent**

Code that lives in the developer's application can be offered to an agent as a custom tool in the Claude Managed Agents beta (`managed-agents-2026-04-01`). The agent requests the call, and once the call is allowed the application performs it. The output travels back as an array of content blocks, paired with an ID such as `sevt_abc123` in `custom_tool_use_id`. This JSON body is POSTed to `https://api.anthropic.com/v1/sessions/$SESSION_ID/events`:

```json
{
  "events": [
    {
      "type": "user.custom_tool_result",
      "custom_tool_use_id": "sevt_abc123",
      "content": [{ "type": "text", "text": "No linting errors found." }]
    }
  ]
}
```

The event type for this reply is `user.custom_tool_result`.